**Q: Quick one: executor is `claude-haiku-4-5-20251001`. Valid advisor IDs?**

The advisor tool (beta) lets your executor, the top-level `model`, consult a second model mid-generation. A Claude Haiku 4.5 executor accepts 17 advisors:

- Mythos: `claude-mythos-5-2`, `claude-mythos-5-1`, `claude-mythos-5`
- Fable: `claude-fable-5-2`, `claude-fable-5-1`, `claude-fable-5`
- Opus: `claude-opus-5-6`, `claude-opus-5-5`, `claude-opus-5`, `claude-opus-4-8`, `claude-opus-4-7`, `claude-opus-4-6`
- Sonnet: `claude-sonnet-5-6`, `claude-sonnet-5-5`, `claude-sonnet-5`, `claude-sonnet-4-6`
- Haiku: `claude-haiku-5-5`

Claude Haiku 4.5 is missing from that list, so it can't advise itself; the only Haiku advisor it accepts is Claude Haiku 5.5. An executor and advisor that don't form a valid pair get a `400 invalid_request_error` that names the pair.